# Comparing the Injection Interfaces of the Zoom Video SDK for Linux

According to the Linux API reference in the Zoom plugin (anthropics/knowledge-work-plugins), the Zoom Video SDK offers an interface for injecting each of audio, video and shared content. Each one hands the application a sender object through a callback.

| | Audio | Video | Share |
|---|---|---|---|
| Interface | `IZoomVideoSDKVirtualAudioMic` | `IZoomVideoSDKVideoSource` | `IZoomVideoSDKShareSource` |
| Sender | `IZoomVideoSDKAudioSender` | `IZoomVideoSDKVideoSender` | `IZoomVideoSDKShareSender` |
| Callback that supplies the sender | `onMicInitialize` | `onInitialize` | `onShareSendStarted` |
| Other callbacks | `onMicStartSend`, `onMicStopSend`, `onMicUninitialized` | `onPropertyChange`, `onStartSend`, `onStopSend`, `onUninitialized` | `onShareSendStopped` |
| Send method | `Send` | `sendVideoFrame` | `sendShareFrame` |

Only the video interface deals with capabilities. Its `onInitialize(sender, supportCapList, suggestCap)` passes a list of supported `VideoSourceCapability` values and a suggested capability, and `onPropertyChange(supportCapList, suggestCap)` passes both as well.

The send methods differ in shape. Audio has one signature, `Send(char* data, unsigned int dataLength, int sampleRate)`. Both overloads of `sendVideoFrame` take `width`, `height`, `frameLength` and `rotation`, preceded by either one `frameBuffer` or separate `yBuffer`, `uBuffer` and `vBuffer` planes. `sendShareFrame` also has two overloads, but only its Y, U and V version accepts `rotation`; the single-buffer version stops at `frameLength`.

All three send methods return `ZoomVideoSDKErrors`. The general-purpose values of that enum are:

```cpp
ZoomVideoSDKErrors_Success = 0,
ZoomVideoSDKErrors_Wrong_Usage = 1,
ZoomVideoSDKErrors_Internal_Error = 2,
ZoomVideoSDKErrors_Uninitialize = 3,
ZoomVideoSDKErrors_Memory_Error = 4,
ZoomVideoSDKErrors_Load_Module_Error = 5,
ZoomVideoSDKErrors_UnLoad_Module_Error = 6,
ZoomVideoSDKErrors_Invalid_Parameter = 7,
ZoomVideoSDKErrors_Call_Too_Frequently = 8,
ZoomVideoSDKErrors_No_Impl = 9,
ZoomVideoSDKErrors_Dont_Support_Feature = 10,
ZoomVideoSDKErrors_Unknown = 100,
```